A platform engineer at an events company runs an overnight job that sets up Zoom accounts for speakers and schedules their rehearsals. Nobody is awake to click a link in an inbox, so the accounts have to be usable at once.

The Zoom plugin for Claude, in the `anthropics/knowledge-work-plugins` repository, covers this case in its "User and Meeting Creation Chain" guide. The `autoCreate` action on `POST /users` creates a pre-activated user who is active immediately, with no activation email required. The guide recommends it for automated provisioning.

One condition applies: the guide notes that user type 2, which means Licensed, is required for `autoCreate`. Two lines of its example show the action and the type:

```javascript
action: 'autoCreate',  // User is immediately active
```

```javascript
type: userInfo.type || 2,  // 2=Licensed (required for autoCreate)
```